A maker of hotel housekeeping software is spinning up a side project, a lost-and-found description writer, where a partner company supplies the key and the storage bucket. The lead developer already has an approved ID from the main product and plans to paste it into the new config to save time.

That reuse falls outside the terms of the ID. It identifies a whole-application user profile for Enterprise Frontier Safeguards (EFS) on Claude Platform. One profile can cover an application in this way when the platform answers No to the question about its end users and holds the key and bucket, and the profile is meant for use with that key and bucket only.

The partner's key and bucket are different ones, so the profile stays out of the side project. It continues to serve the housekeeping product, paired with the key and bucket that the company holds.